A declared quality probe fills a gap left by a Claude cost walk, the search for a cheaper model and effort pairing. By construction the walk never fires the expensive corner of the model × effort grid, so a migration that passes early does not learn the quality ceiling. The probe is one cell: either the top-right cell (top tier at high effort) or the above-grid frontier tier at low effort. It runs outside the cost walk, is marked as a quality reference in the plan, and is skippable on tight budgets.